Two questions help decide whether to put a task in an automated revision loop. Does the model's answer get demonstrably better once it is given feedback? Can the model write meaningful feedback on such an answer by itself? A yes to both marks a good fit for evaluator-optimizer, the agent pattern from Anthropic's Claude Cookbook (published December 19, 2024) in which one LLM call drafts a response and another reviews it, round after round.